The Mollie MCP server, which its Claude marketplace listing describes as turning the Mollie API into a toolkit for AI agents, includes three tools named for payment links. They are `CreatePaymentLink`, `GetPaymentLink` and `AggregatePaymentLinks`. The listing shows them as separate entries from the similarly named payment tools `CreatePayment`, `GetPayment` and `AggregatePayments`.